Keeping inference inside US data centers on Claude Platform on AWS costs 1.1x the standard price; this option is the US inference geography. Paying standard pricing goes with the other option, Global, under which a request's inference can be routed to any data center Anthropic operates around the world. US and Global are the two geographies the platform supports for data residency.